An unscoped rule in Claude Code is a rule written without `paths:`, the setting that limits a rule to matching files such as `src/api/**`. Anthropic's June 18, 2026 article on steering Claude Code says such a rule is "mechanically identical to putting the content in CLAUDE.md." It is always loaded, and it always costs tokens, including during work that has nothing to do with the rule's subject.